**New here. How do I tell Claude Code's security-guidance plugin about our own rules, like admin routes needing a role check?**

Create `.claude/claude-security-guidance.md` in your project and describe your threat model and review checklist in plain language:

```markdown
# Security guidance for this repo

- All routes under `/admin` must call `require_role("admin")` before any database read.
- Use `crypto.timingSafeEqual` for token comparison instead of `===`.
```

The model-backed reviews (end of turn, and commits or pushes Claude makes) load this file as additional context alongside the built-in vulnerability checklist. It can only add: a rule telling the reviewer to ignore a vulnerability class does not suppress those findings. The rules guide the reviewer, so writes are not blocked and not every violation is guaranteed to be caught.